The developer of a fishing-charter booking site ran every OpenSSL command without errors, then refreshed the Claude Console expecting his new private connection to look finished. A label next to its name says otherwise.

That label is the **Needs certificate** badge on an MCP tunnel, the Claude Platform research preview feature that lets Claude call a private MCP server. The quickstart's next step is to give the Console the certificate of the CA (certificate authority) that signed the proxy's server certificate.

To clear the badge, he opens the tunnel detail page, clicks **Add certificate**, and supplies the CA certificate, which in the quickstart is `data/ca.crt`. He can upload the file or paste its contents instead. Once it is added, the badge beside the tunnel's name goes away.